**Q: Our data sits in several different systems that we query together through Starburst. Is there a way to let Claude pull from that?**

Yes. The Claude marketplace on claude.com lists a Starburst plugin for this purpose, and the listing sums it up in one line: "Securely retrieve data from your federated data sources". Federated here means data held in separate sources that are reached together. The plugin works through the Starburst MCP server, which is the component that gives Claude a tool for getting at that data. The marketplace page for Starburst has an "Add to Claude" link for adding it.